**Q: How do I get angle cuts in a QuickDesign video?**

Ask for them in so many words. The QuickDesign CLI skill (`quickdesign`, in the anthropics/claude-plugins-community repository) keeps the camera fixed by default and lets Claude switch to multi-angle only on an explicit request. Phrasings it gives as examples include "alternate angles each segment", "cinematic cut to close-up at the hook", "include an over-shoulder shot of the product" and "studio-style multi-cam UGC". If your brief leaves Claude unsure, it calls the `AskUserQuestion` tool and offers two choices: Fixed camera, recommended for documentary UGC (creator-style footage), or Multi-angle, meaning cinematic cuts.